Kenji belongs to both the mobile group and the release group, and he uses Claude Code on a desktop and a laptop. He asks his administrator whether he gets two sets of rules, and whether they differ by machine.

His Enterprise organization uses group configurations in Claude Code server-managed settings, a feature not yet available to organizations with HIPAA enabled. In group-based mode, a member receives at most one configuration, and it is identical on every device. If both of Kenji's groups have configurations, he gets the one ranked highest, on desktop and laptop alike.

Everyone who isn't in a group with a configuration receives the catch-all, the configuration set on **Everyone else**, provided one has been set. That includes a member whose only group with a configuration was deleted.